**Q: New to Managed Agents here. My scheduled deployment run failed yesterday, and today I added `deployment_run.failed` to my webhook endpoint. When does yesterday's event show up?**

It won't. A Managed Agents webhook event goes only to the endpoints that are subscribed to its type at the moment the event is emitted. If nothing was listening for `deployment_run.failed` yesterday, that event was never delivered, and adding the subscription now doesn't backfill it.

For yesterday's failure, fetch the deployment run and read `error.type` and `error.message`. For the future, choose event types ahead of need: subscriptions are set per `data.type` value in the Console under Manage, Webhooks, so add each type before the activity you want to observe begins.